**Letter to a front-end developer who is taking over the billing page**

Hello,

The billing page now has a "Link your Claude organization" button, which starts the approval for Linked billing. It is part of Claude Platform OAuth, a Beta Service. Treat it as prerelease software that can change and might not be suitable for production use.

Here is the element, with the logo's path left out:

```html
<a class="claude-button" href="/claude/billing/link">
  <svg xmlns="http://www.w3.org/2000/svg" viewBox="0 0 24 24" width="20" height="20" aria-hidden="true">
    <!-- the logo's path element -->
  </svg>
  Link your Claude organization
</a>
```

You won't find the button's styles in the page's `<head>`. Anthropic supplies them as a `<style>` block meant for the `<head>`, but our Content Security Policy doesn't allow inline styles, so the same rules live in our style sheet.

Please take care with any link rule that you add there. A selector such as `.nav a` can override the button's styles, and the button would no longer match its specified colors and sizes. Write such rules so that they skip elements with the `claude-button` class.

You are free to resize the button and to choose light or dark. The font, the colors and the size of the logo compared with the words have to stay as they are.

If the back-end team makes the route require a form submission such as a `POST`, replace the link with `<button type="submit" class="claude-button">` in a form whose action is the route. The logo, words and styles carry over. A `form-action` directive in our policy would then have to list `https://auth.claude.com`.